A platform engineer named Tomás wants Claude to reach three things on AWS: a storage bucket, the container registry API, and an internal endpoint behind API Gateway. Before filling in **Allowed websites** on a Claude Tag custom connector of type **AWS SigV4**, he needs to know which addresses will work.

Agent Proxy, the component that signs outbound requests, reads the service and region from the hostname. It signs these regional forms:

- `service.region.amazonaws.com`
- S3 virtual-hosted-style endpoints, such as `my-bucket.s3.us-east-1.amazonaws.com`
- Hosts with extra parts before the service name, provided the region is the last part before `amazonaws.com`, such as the Amazon ECR API host `api.ecr.us-east-1.amazonaws.com` or the API Gateway invoke host `abc123.execute-api.us-east-1.amazonaws.com`

All three of his targets have a host in one of these forms. Region-less hosts work only for S3 and a fixed set of services that includes IAM and STS. Requests to other hostnames fail before reaching AWS.